To see the alias, edition, API version, instance URL and username of the connected org, a user of the Salesforce Development plugin types `/org`. Browser authentication to a new org, optionally making it the project's default target, uses `sf org login web` and is reached through `/login`. Signing out of a single org or of all orgs relies on `sf org logout`; that action is destructive and is confirmed first by the `/logout` command.